**Q: Long Claude Code session, context nearly full. Do I need to trim it by hand?**

Claude Code handles the limit automatically. The context window is the amount of conversation, file contents, command outputs and other material that Claude can store and reference. Once you hit that limit, Claude Code compacts the conversation: it works out on its own what can be removed and what can be summarized, which brings the context window back down to a usable size. Because compaction works by dropping or summarizing material, some earlier content may afterwards be present only as a summary, or may be gone from the window.